**Test plan: creating budgeted Claude Managed Agents sessions with the Python SDK**

A wrapper that starts Managed Agents sessions with a spend cap has a small number of inputs, and each has a strict rule worth testing. The baseline call goes through the SDK's `beta` namespace:

```python
session = client.beta.sessions.create(
    agent=AGENT_ID,
    environment_id=ENVIRONMENT_ID,
    budget={
        "type": "limit",
        "max_list_cost": {"amount": "2500", "currency": "USD"},
    },
)
```

**Baseline.** The call above should succeed with a cap of $25.00 on list cost, the session's consumption priced at public list rates. The amount is counted in cents. Assert that the wrapper always sends `"limit"` as `type`, since that is the only value.

**Unit conversion.** A caller asking for $5 must produce `"500"`, and one asking for fifty cents must produce `"50"`. A wrapper that passes `"25"` for twenty-five dollars sets a valid cap of twenty-five cents, so the API will not catch the mistake.

**Amount format.** The field takes an integer string above zero without leading zeros; it is a string so that no float rounding is applied. Check that the wrapper never emits `"25.00"` (decimal forms are rejected), `"02500"` or `"0"`.

**Currency.** The code is uppercase ISO-4217, and `USD` is the sole supported value.

**Late budget.** Create a session with no `budget`, then try to add one by update. Expect a 400. Budgets are create-only, and an update can do just two things to an existing one: change its cap or remove it.

**Unpriced model.** Where an agent uses a model with no list price, a budgeted create should return a 400. The same result applies when the unpriced model belongs to any agent on a multiagent roster, including the advisor's model. If such a model enters the usage of a budgeted session that is already running, a budget change is rejected and only removal resumes the session.